**Migration guide: turning a one-at-a-time Python job into a Message Batch**

A nightly script that asks Claude Opus 5.6 to describe catalog items one by one does not need immediate answers. Moving it to the Message Batches API, which processes requests asynchronously, halves the cost, because all batch usage is charged at 50 percent of standard API prices. Each model has separate batch input and batch output rates in dollars per MTok (million tokens).

**What stays.** The Messages API parameters, such as `model`, `max_tokens` and `messages`, carry over into each entry's `params` object. In the Python SDK they are wrapped in `MessageCreateParamsNonStreaming`.

**What is new.** Every entry needs a unique `custom_id` of 1 to 64 letters, digits, hyphens or underscores (`^[a-zA-Z0-9_-]{1,64}$`). An item key such as `lamp/17` contains a slash and has to become something like `lamp-17`.

```python
import anthropic
from anthropic.types.message_create_params import MessageCreateParamsNonStreaming
from anthropic.types.messages.batch_create_params import Request

client = anthropic.Anthropic()

items = {"lamp-17": "brass desk lamp", "rug-03": "wool hallway rug"}

message_batch = client.messages.batches.create(
    requests=[
        Request(
            custom_id=key,
            params=MessageCreateParamsNonStreaming(
                model="claude-opus-5-6",
                max_tokens=1024,
                messages=[{"role": "user", "content": f"Describe this item: {name}"}],
            ),
        )
        for key, name in items.items()
    ]
)

print(message_batch)
```

**What breaks.** Code that expects generated text from this call must change. The response is a description of the batch. Its `processing_status` is `"in_progress"`, and `results_url`, `ended_at` and `cancel_initiated_at` are `null`. For a newly created batch of two requests, `request_counts` lists `processing` as 2, with zero under `succeeded`, `errored`, `canceled` and `expired`.